**Q: What's the actual difference between `query()` and `ClaudeSDKClient` in the Python Claude Agent SDK?**

The difference is memory. `query()` creates an independent, stateless session each time you call it, so nothing carries over from one call to the next. `ClaudeSDKClient`, opened as an async context manager, keeps conversation state across all the queries you send inside its block, and every `receive_response()` call builds on the context that came before it.

```python
from claude_agent_sdk import ClaudeAgentOptions, ClaudeSDKClient

async with ClaudeSDKClient(options=ClaudeAgentOptions(model="claude-opus-5-5")) as research_agent:
    await research_agent.query("What are the top AI startups?")
    async for msg in research_agent.receive_response():
        print(msg)
```

Pick `ClaudeSDKClient` when a later question depends on an earlier answer, and keep `query()` for unrelated one-off questions.